`user.message` and `user.define_outcome` are the two events that carry a client's intent under the `auto` tool permission in Claude Managed Agents (beta) multiagent sessions. When the server evaluates a tool call under `auto`, it treats the text of `user.message` events and the description in a `user.define_outcome` event as what the client wants, and only when they are sent on the primary thread. Intent is not the server's sole input, however. It can still read other text in the session, and that text can influence the decision, including toward allowing the call.